`Author`, `Note` and `SaveNoteResponse` are the three Pydantic models in the Claude Cookbook's Python recipe on Pydantic and Anthropic tool use (April 12, 2024). `Author` and `Note` validate the input that Claude provides when it calls a note-saving tool, while `SaveNoteResponse` describes the tool's result. In `Note`, only `note` and `author` lack defaults.

```python
from pydantic import BaseModel, EmailStr, Field

class Author(BaseModel):
    name: str
    email: EmailStr

class Note(BaseModel):
    note: str
    author: Author
    tags: list[str] | None = None
    priority: int = Field(ge=1, le=5, default=3)
    is_public: bool = False

class SaveNoteResponse(BaseModel):
    success: bool
    message: str
```